**Q: What do "New", "Existing" and "Previously Passed" mean in the deal-sourcing skill's output?**

They are the three labels that the skill's CRM check, its search for earlier contact with a target, assigns to each company. The deal-sourcing skill belongs to the private-equity plugin in Anthropic's anthropics/financial-services repository, and it defines the labels this way:

- "New" means no prior contact.
- "Existing" means prior correspondence was found, and Claude is told to summarize it.
- "Previously Passed" means there is evidence of a prior pass on the company.

In the skill's example flow, the label decides who gets an email: Claude drafts personalized outreach for the companies marked "New".